**I'm writing a parser for the Compliance API effective settings response. What's the shape, and should I match on the labels admins see?**

The response of `GET /v1/compliance/organizations/{organization_id}/settings` has a `type` of "effective_organization_settings" and contains `organization_id`, an `api_keys` array and a `settings` array.

Entries in `settings` are typed objects such as Boolean, Integer or String, among other kinds, so they don't all look alike. A Boolean entry is a single true/false flag with `type` "boolean" and a `name` such as `analytics_api_enabled`.

Match on `name`. Many settings correspond to a label in organization settings ("Analytics API" for `analytics_api_enabled`), but those admin-setting labels can change and can differ between organizations.